# Who can fix a Claude Tag error: Slack admins, Owners and account holders

Claude Tag joins two systems, a Slack workspace and a Claude organization, and each has its own administrators. Several errors are resolved by finding the person with the right authority.

**An Owner of the Claude organization** handles restricted settings. The message "You don't have permission to change this setting. Your previous setting is unchanged." can appear at `claude.ai/admin-settings/claude-tag` or on the **Admin** tab of a channel's Configure page. It means your role opens the Claude Tag settings but can't change this particular one, so ask an Owner to make the change. Holding the **Claude Tag Admin** permission doesn't always remove the limit, because some settings, such as **Channels Claude can search**, still need an Owner.

**A Slack admin** issues pairing codes, which link a workspace to a Claude organization. When the console calls a claim code invalid, expired, or already used, the admin sends `@Claude connect` again and the fresh code is pasted immediately, with no reinstall. The same command helps when a workspace is covered by an Enterprise Grid pairing rather than paired on its own and a person gets the DM **This workspace isn't set up for your Claude organization yet**: a Slack admin of that workspace can pair that one workspace with the person's organization.

**The account holder** can clear "This workspace is connected to a different Claude organization" alone. They sign out at claude.ai if the browser holds a different Claude account, DM `@Claude`, select **Connect Claude account**, and sign in with an account from the paired organization. Using their own organization in that workspace instead takes a request to a Slack workspace admin.